**Service terms and data credits for custom Claude for Android widgets**

A custom Claude for Android widget can draw on outside services, and the user is responsible for following the terms of those services, including any limits on automated access. For some sites that ask for a credit, the widget's page in the Claude app names where the data comes from. Custom home screen widgets are in beta on the Pro, Max, and Ultra plans.